**Q: When iterating on a Claude app against an eval, the model that analyzes failures has to be the same one I'm testing, right? Otherwise it isn't a fair comparison.**

It doesn't have to be. An eval hill-climb, the loop of running the eval, reading failures and making a change, has two separate roles. The model under test runs your app on the eval cases and produces what gets scored. The diagnosing model reads the transcripts and proposes the next change.

Using a stronger model for diagnosis is often worth it, and the model under test stays whichever one you are evaluating. In the `/claude-api hillclimb` workflow, the diagnosing model can be chosen freely unless you object.